# Cash and Finance Ratings in the Business-Pulse Skill

Anthropic's Small Business plugin, kept in the GitHub repository anthropics/knowledge-work-plugins, includes a skill called business-pulse. Its reference file `thresholds.md` sets the red, yellow and green cutoffs for each section of the pulse, the status report that the skill produces. The values are defaults for small and medium businesses (SMBs), and they are meant to be edited to match the owner's actual targets and plan.

The Cash & Finance section rates three measures.

**Cash runway** is expressed in months. Six months or more is green, and that figure is marked in the file as one to confirm with the owner. A runway of 3–6 months is yellow, and anything under 3 months is red.

**Revenue trend** is measured month over month (MoM). Flat or growing revenue, meaning 0% or above, is green. A change between -5% and 0% is yellow, and a fall below -5% is red.

**AR aging** looks at how long accounts receivable (AR), the invoices customers owe, have gone unpaid. The rating is green when no invoice is past 31 days and yellow when any invoice is 31–60 days past due. Red has two triggers, and either is enough: any invoice 60+ days past due, or a total in the 61+ day bucket that exceeds 10% of AR.

Alongside the colors, the section has an overdue threshold that governs how late invoices are reported. Any single invoice more than 30 days past due is named explicitly in the pulse rather than just counted. An invoice 45 days late would therefore turn AR aging yellow and also appear by name.

The plugin's README states that it does not provide financial, tax, legal, or HR advice, and that outputs should be reviewed before use.